The demand-draft skill in the claude-for-legal litigation-legal plugin requires that a pinpoint cite, a reference to a specific contract section, support the whole proposition it is attached to. If a letter asserts "Section 4.2 requires payment within 30 days upon invoice receipt," that section must cover the obligation, the trigger and the window. When it covers only one, the cite is split, as in "Section 4.2 (payment obligation); Section 4.3 (30-day window)", or the proposition is narrowed. A partial cite, the skill warns, lets the counterparty answer with the full text and flip the posture.